A product manager building a writing assistant notices that her intake form yields bland drafts, and users keep asking for text in their own voice. She looks for a company that faced the same wall.

Pressmaster, a startup that builds thought leadership content on the Claude Platform, did. Its first version turned answers from a static questionnaire into copy, and generic prompts gave generic output. CEO and co-founder Raoul Plickat recalled, "More and more users were asking for tools to help them create first-person content." The team wanted something that sharpened as it learned about a person. Pressmaster pivoted to a dynamic system that models how each user thinks about their domain, built over time from interviews, voice recordings, uploaded materials and platform interactions, so drafts reflect how the person would say something as well as what they know.